The `retry-after` header on a Claude API 429 holds a number of seconds. It tells the client how long to wait before sending the rate-limited request again, so a value of 20 would mean a 20-second pause. Code that reads this header must cope with its absence: a 429 raised because the organization reached its usage tier's monthly spend cap comes without `retry-after`, and retries of that request fail until access resumes.